If a setting is configured in a different vendor's console, Anthropic has no way to read it, and Security posture in claude.ai cannot check it against a recommendation automatically. A person decides the result instead. Security posture, which compares an organization's Claude settings with Anthropic's recommended security controls, labels controls that depend on a person for this reason as manual controls. The identifier `oauth_conditional_access` belongs to one.